**Q: Virtual camera video stutters in Zoom (Windows Meeting SDK). Should I just push frames as fast as possible?**

No. The Zoom plugin's send-raw-data guide blames choppy video from the Zoom Meeting SDK for Windows on wrong frame timing, and the remedy it gives is to match the frame rate (FPS, frames per second) that the SDK suggests. That suggestion, based on the network, arrives in the `onPropertyChange` callback of your `IZoomSDKVideoSource` implementation, in the `frame` field:

```cpp
void onPropertyChange(IList<VideoSourceCapability>* caps, VideoSourceCapability suggest) override {
    target_width_ = suggest.width;
    target_height_ = suggest.height;
    target_fps_ = suggest.frame;
}
```

Store the value as shown and pace your sending loop to `target_fps_`.